# Dividing an MCP Server into Tools

Every Model Context Protocol (MCP) server exposes tools. The `build-mcp-server` skill, from Anthropic's mcp-server-dev plugin, holds that the way operations are carved into tools matters more than most people expect, because tool schemas land directly in Claude's context window. It offers two patterns and a hybrid.

## Pattern A: one tool per action

With fewer than about 15 operations, each gets a dedicated tool with a tight description and schema:

```
create_issue    — Create a new issue. Params: title, body, labels[]
update_issue    — Update an existing issue. Params: id, title?, body?, state?
search_issues   — Search issues by query string. Params: query, limit?
add_comment     — Add a comment to an issue. Params: issue_id, body
```

The skill's reasoning is that a single reading of the tool list shows everything that is possible, so no discovery round-trips are needed, and each schema validates its inputs precisely. It finds the pattern especially good for MCP apps, servers that render interactive widgets in chat, since each widget binds naturally to one tool.

## Pattern B: search + execute

An API with dozens to hundreds of endpoints calls for a different design. Listing every operation as a tool, according to the skill, floods the context window and degrades model performance. The server instead keeps the full catalog internally and exposes two tools:

```
search_actions  — Given a natural-language intent, return matching actions
                  with their IDs, descriptions, and parameter schemas.
execute_action  — Run an action by ID with a params object.
```

The intended flow is search, pick, execute, which keeps the context lean.

## The hybrid

The two patterns can be combined. The 3–5 most-used actions are promoted to dedicated tools, and the long tail stays behind search/execute.